**Q: Getting `400 Bad Request` with `HeaderMismatch` from an MCP server after bumping my client's version. Cause?**

Check whether you changed the version in only one of its two places. With the Model Context Protocol (MCP) Streamable HTTP transport, revision 2026-07-28, the `MCP-Protocol-Version` header MUST equal the `io.modelcontextprotocol/protocolVersion` field in the request body's `_meta`. When they differ, the server MUST reject the request with `400 Bad Request` and a `HeaderMismatch` JSON-RPC error.

The header:

```http
MCP-Protocol-Version: 2026-07-28
```

must agree with the value inside `params`:

```json
"_meta": {
  "io.modelcontextprotocol/protocolVersion": "2026-07-28"
}
```

The `_meta` excerpt shows only the version field. Set both values to the same string and resend.